**The Workiom plugin for Claude is just a connector and nothing more, right?**

No, the connector is one of two parts. The Claude marketplace listing for the Workiom plugin shows two items under "What's included." The first, named Workiom, is the connector, and it connects to mcp.workiom.com. The second is named `workiom-vibe-apps`, and its job is to generate Workiom vibe apps. Those are self-contained pages that run inside a Workiom workspace and read and write its lists using the viewer's own session. Adding the plugin therefore brings the connection to mcp.workiom.com together with the component that generates the apps.